An IT administrator is asked to roll out an AI platform and needs to know whether different groups can get different access, and whether spending will be visible. League CEO Dan Galperin spoke to both in Anthropic's customer Q&A with League, a regulated healthcare software company. "Security is the first question on everything we do," he said, adding that Anthropic clearly treats it the same way. He listed what the controls let League do: tier model access, manage which connectors are available and to whom, and set the boundaries it needs. Galperin called Claude Security excellent and said the spend and usage transparency is the best League has seen in this market. Most important to him, he said, Anthropic already understands what it takes to operate in a regulated industry.